An engineer at a property-listings company knows exactly which floor-plan job she can sacrifice to free a full disk. She has its session ID, but Docker shows dozens of volumes and containers, and she needs the right pair.

Self-hosted Claude Managed Agents on Docker Compose makes both findable from the session ID. A session's volume is named `<project>-ws-<session-id>` and appears in the output of `docker system df -v`. Its container carries the label `cma-server.session=<session-id>`, which `docker ps` can filter on:

```bash
docker system df -v
docker ps --filter label=cma-server.session=<session-id>
```

She then stops the container that the filter returns with `docker stop`. Stopping a session's container also removes it, so no separate removal command follows. Any other session that's filling the disk gets stopped the same way, before she deletes the chosen volume.